An engineer at a print shop has certificates ready for connecting the job-queue server to claude.ai, plus a secret from the administrator, but nothing is running yet.

A Claude Enterprise MCP tunnel on Docker Compose starts in two steps, both from the deployment directory. First, store that secret, the connect token, in `data/connect-token`:

```bash
(
  sudo -v && printf 'Connect token: ' && read -rs TOKEN; echo
  [ -n "$TOKEN" ] && printf %s "$TOKEN" |
    sudo install -m 0400 -o 65532 -g 65532 /dev/stdin data/connect-token &&
    sudo ls -l data/connect-token
)
```

Run it in bash or zsh and paste the token at the prompt. The file is installed with mode `0400` for user and group `65532`. It was written correctly if the listing shows the current time and a size above zero. Second, bring up the tunnel stack:

```bash
docker compose up -d
```